**What does Anthropic suggest using agents for in middle-office risk management?**

Anthropic's guide "The AI investment firm" lists four main use cases for risk management in the middle office. The first is drafting daily risk commentary, which risk managers review before they sign off. The second is investigating limit breaches, where Claude looks into each breach or near-breach that a program has flagged. Third comes designing and testing new stress scenarios, which agents run through the firm's risk engine. The last pairs two jobs: validating models, using Claude Code with read-only access, and monitoring counterparties such as prime brokers, exchanges and custodians with scheduled agents.